**Are the times on a Claude API Message Batch object Unix timestamps? I was going to parse them as integers.**

They are strings, so integer parsing will fail. All five time fields on a Message Batch, `created_at`, `expires_at`, `ended_at`, `cancel_initiated_at` and `archived_at`, use the RFC 3339 datetime format:

```json
"created_at": "2024-08-20T18:37:24.100435Z"
```

Your parser also has to accept null for three of them. `ended_at` is specified only once processing ends, and `cancel_initiated_at` only if cancellation was initiated. `archived_at` is nullable too, and marks when the batch was archived and its results became unavailable. `created_at` and `expires_at` are always strings, and the expiry falls 24 hours after creation.